Teams still running Claude Sonnet 4.5 were pointed to a replacement when that model was deprecated on September 30, 2026. The recommended target had been out since September 28, 2026, on five platforms: Claude in Microsoft Foundry, Claude Models on Google Cloud (Google managed), Claude Platform on AWS, Claude in Amazon Bedrock, and the Claude API. That replacement was Claude Sonnet 5.5, model ID `claude-sonnet-5-5`.